**Decision guide: does Evidence Skills by Devkind fit the work?**

Four questions help a developer judge whether the Evidence Skills by Devkind plugin matches a project.

*Is the work done with Evidence.dev?* The plugin's Agent Skills are written for Evidence.dev, so the plugin is relevant when that is the tool in use.

*Will an AI coding agent be doing the work?* AI coding agents are the intended users of the skills, according to the plugin's listing in the Claude marketplace.

*Does the task fall within a covered area?* A task that involves maps or charts matches the stated coverage. So does one that concerns data sources or inputs. Custom components and the CLI, meaning the command-line interface, complete the set of six topics that the listing names.

*Are unofficial skills acceptable?* Devkind made the plugin, and its description calls the Agent Skills for Evidence.dev "Unofficial". The same listing carries the "Anthropic verified" mark. A developer who reports on the plugin to a team should pass along both points, along with the fact that Devkind is the maker.

Consider a developer who wants an AI coding agent to work on a map and a custom component in Evidence.dev. Both tasks are among the plugin's listed topics, which leaves the unofficial status as the remaining point to weigh.